**Middleware in the Anthropic TypeScript Foundry SDK**

Middleware support was added to the client of the Anthropic Foundry SDK for TypeScript in version 0.3.0, released on 2026-06-05. The release notes listed it as a client feature, separate from the API change in the same version, which marked Claude Opus 4.1 as deprecated. The Foundry SDK is the package in `packages/foundry-sdk` of the `anthropics/anthropic-sdk-typescript` repository.